`/claude-api migrate` replaces budget-based thinking with adaptive thinking as one of its breaking parameter changes. The subcommand comes from the `claude-api` Agent Skill and updates Claude API code for a newer Claude model. The conversion switches the `type` value and drops `budget_tokens`, where `N` stands for the token budget:

```text
Before: thinking: {type: "enabled", budget_tokens: N}
After:  thinking: {type: "adaptive"}
```